**Questions and answers: existing and proposed material in html-plan**

A plan written with the html-plan plugin shows both what exists and what is proposed. These answers follow the plugin's blocks reference.

*How does a line show that it is new, gone or altered?*
One convention runs through the line-based blocks. The first character is `+` for added or proposed, `-` for removed and `~` for changed.

*When is a screenshot the right exhibit?*
Screenshots are for UI that exists. The element is `doc-shot`, written as `doc-shot src="before.png"`, and it works the same way as `doc-mock` but holds a screenshot.

*What about UI that has not been built?*
That calls for a `doc-mock`, which presents real HTML in a frame scaled to fit the column.

*How is a command-line feature shown?*
A behaviour whose output is text, such as a CLI, a log or a generated file, becomes a mock with `frame="terminal"`. A `doc-code` block of the output is the alternative.

```html
<doc-mock frame="terminal" title="postbox" w="470"><template><span class="dim">></span> postbox send --at "mon 8:00"
<span class="g">✓</span> Scheduled for <b>Mon 8:00</b></template></doc-mock>
```

*Where do `dim` and `g` in that example come from?*
They are helpers of the terminal frame, a dark mono surface. The full set is `<b>` plus the classes `.dim .g .r .y .b .m .o .inv .box`.

*How wide can a terminal mock be?*
It should stay at `w` ≤ 480, or about 55 columns. The example uses `w="470"`, which is inside that limit.